Sentiment maintenance sits among the business-impact criteria for a Claude support chatbot, next to deflection rate, customer satisfaction score and average handle time. It takes two readings per conversation with sentiment analysis tools, one at the beginning and one at the end. A conversation counts toward the goal when customer sentiment has held steady or improved between those readings. The aim is for 90 percent of interactions to meet that standard.